Teams that would rather not allowlist Anthropic's egress ranges on their authorization server change three components of a Claude Platform MCP tunnel (research preview) deployment. The proxy gains an entry such as `auth: http://your-auth-server:8080` under `routes`, beside `mcp: http://your-mcp-server:8080`, and is restarted. The authorization server publishes discovery metadata that splits its endpoints between the public host and the tunnel. The MCP server names the tunnel hostname as its authorization server. Done in that order, these edits route the backend OAuth calls through the tunnel.